**Q: Can one Claude model ask another for help while it's still in the middle of producing an answer?**

It can, through the advisor tool on Claude Platform. The tool involves two roles. The executor is a faster model, and it carries out the generation. The advisor is a more capable model that the executor can consult mid-generation.

What the executor gets back is guidance: a plan for the task, or a course correction when the work needs to change direction. Picture a multi-file refactor. The executor handles the edits, and when it reaches a tricky design decision it can turn to the advisor for a plan before continuing. The consultation happens during generation, not as a review after the answer is finished.